**Q: I'm new to Claude Managed Agents on Amazon Bedrock. I have an agent and a sandbox already, so what does the JSON look like to open a session and ask it something straight away?**

A Create Session request (`POST /anthropic/v1/sessions`, beta) can do both in one call. The `agent` string is the agent ID, which pins the latest version for the session. `environment_id` is the ARN of the sandbox, `execution_identity` is the IAM role the session runs as, `initial_events` holds the first message, and `title` is a readable name.

```json
{
  "agent": "agent_011CZkYpogX7uDKUyvBTophP",
  "environment_id": "arn:aws:bedrock-agentcore:us-east-1:111122223333:runtime/example-sandbox-a1b2c3d4e5",
  "execution_identity": {
    "role_arn": "arn:aws:iam::111122223333:role/ExampleRole",
    "type": "aws_role"
  },
  "initial_events": [
    {"type": "user.message", "content": [{"type": "text", "text": "Summarize claim 2291."}]}
  ],
  "title": "Claim 2291"
}
```

With no S3 resource and no S3 skills folder, a request with `initial_events` can wait for the sandbox and fail if it does not start.